Writing a new connect token through your secrets tool is half of the fix for a leak on a Claude Enterprise MCP tunnel running on Helm. Verify that the Secret, which you keep, now contains that token, and make sure that the leaked one is never written back. The other half is a restart, finished only when all old pods are gone and every new one is Ready (connected to Anthropic). You trigger it by applying any new value for `tunnel.tokenVersion`.